**Programmatic checks for grading Claude application outputs**

A programmatic check grades an eval output with code, with no language model acting as judge. When grading the outputs of a Claude application, it is the preferred method wherever such a check exists. The alternative, an LLM grader, is convenient and usually reasonable, but it can be gamed and can fixate on surface features. The preference has one condition: a check in code must be available for the property being graded.